**Systemic versus individual OneLogin email mismatches in Claude**

A systemic attribute mapping problem is one where most or all people provisioned to Claude through OneLogin share the same email format mismatch between SCIM provisioning and single sign-on. Its fix lies in the SCIM attribute mapping of the identity provider (IdP). An issue that touches only one or two people is likely specific to those accounts, so the admin checks each profile directly at Users → [Affected User] → User Info. The distinction applies to Enterprise plans and Console organizations using SCIM.